**What Rotate Tunnel Token does to connections**

`POST /v1/organizations/tunnels/{tunnel_id}/rotate_token`, a beta endpoint of the Claude Admin API, invalidates an MCP tunnel's old token for new connections only. Connections that are already established are not severed by the rotation. A connector that is restarted after the rotation must use the new token value. The endpoint is deprecated, superseded by `/v1/tunnels` on the Claude API, and will be removed after a migration window.